Getting raw video out of a Zoom meeting on Windows depends on five steps, and the Zoom plugin's Meeting SDK troubleshooting guide says to review them all when no frames come through. The raw data helper is made by `CreateRawdataRenderer()`, the `IZoomSDKRendererDelegate` interface needs a correct implementation, and the delegate is set through `setRawDataResolution(...)` and `subscribe(...)`. After the join, `StartRawRecording()` has to be called, and streams are requested by `Subscribe(userId, Raw_Video_On)`. The telltale symptoms are `onRawDataStatusChanged()` firing without frames, or no call at all to `onRawDataFrameReceived()`.